Brendan MacLean, principal developer of Skyline at the University of Washington's MacCoss Lab, drew one conclusion from 17 years of onboarding developers: building context with Claude works the way onboarding a new hire does. Nobody would hand a new hire a 700,000-line codebase and expect results on day one. The method is to find a contained project, walk the newcomer through it, and expand their scope as their understanding grows.